**I thought work only landed in my self-hosted environment's queue when a brand-new session started. Can an old session add work too?**

Yes, there are two triggers. In a self-hosted environment on the Claude API, a work item is queued when a session is created, and one is also queued when a long-dormant session receives a new message. An old session that has been idle for a long time can therefore generate work again.

The environment worker, provided pre-built in Anthropic's SDKs and CLI, polls that queue through the beta Poll for Work endpoint (`GET /v1/environments/{environment_id}/work/poll`) and executes the work in a self-hosted sandbox. Each item arrives as a `BetaSelfHostedWork` object.